**One routine, two delivery routes, one rule**

Kwame saved a `deploy` routine in claude.ai, and it reaches his Claude Code sessions in two forms. Sometimes it arrives as a skill synced from claude.ai, and sometimes Claude Desktop delivers it to the session as a plugin. He wants Claude blocked from using it and has been planning to write a rule for each form.

A single deny rule is enough, because Claude Code extends it across both:

| Deny rule | Names | Also blocks |
| :- | :- | :- |
| `Skill(anthropic-skills:deploy)` | The synced skill | That skill when Claude Desktop delivers it as a plugin |
| `Skill(deploy:deploy)` | The plugin form | The synced skill |

This widening belongs to deny rules. An allow rule is matched only against the skill's own name and the name in Claude's invocation.